**What header does Resumable Messages need, and what terms cover it?**

*Before our team adopts Claude's feature for pausing and continuing long responses, I have to write down the header value and the contract status. Half our calls are plain non-streaming requests, in case that matters.*

The beta header is `resumption-2026-10-08`. Your non-streaming calls are fine, because a request that enables Resumable Messages on Claude Platform can pause whether or not it streams.

For the contract status, record it as beta. Anthropic provides Resumable Messages under the agreement you already have with it, such as the Commercial Terms of Service (https://www.anthropic.com/legal/commercial-terms), together with the Beta Services section of the Service Specific Terms (https://www.anthropic.com/legal/service-specific-terms).